`limit` sets the page size, not the total number of results, wherever the SDK or the `ant` CLI fetches further pages of Claude Enterprise Plugins API results automatically. C# and Go write it as `Limit`, and Java and Rust as `.limit()`. In this Python example, `limit=20` sizes each page, and the loop continues into later pages as needed.

```python
client = anthropic.Anthropic()

plugins = client.organization.plugins.list(owner_type="organization", limit=20)

# Automatically fetches more pages as needed.
for plugin in plugins:
    print(f"{plugin.id}: {plugin.name}")
```